**Piping a key from a secret manager into `ant`**

When a Claude API key lives in a secret manager, `ant` CLI 2.0.0 can receive it through a pipe instead of a flag value. The credential consumes the whole of standard input, which leaves none for a request body, so the body has to be given with flags. The option that enables this is `--api-key-stdin`, and its counterpart for authentication tokens, `--auth-token-stdin`, carries the same constraint.

```bash
# The secret manager prints the key and ant reads it
op read op://vault/anthropic/api-key | ant --api-key-stdin models list
```